Workflows on the Claude API, which are predefined series of calls to Claude, are far less flexible than agents, where Claude plans how to use a set of basic tools. A workflow is dedicated to solving specific types of tasks. It also generally gives a more constrained user experience, because the exact inputs to the flow need to be known.